Blocking every long-term bearer token in an AWS account, whether its IAM user exists today or is created next month, depends on where the administrator puts the Deny policy. These tokens are Amazon Bedrock API keys, which can call Claude in Amazon Bedrock without request signing. A policy placed on an individual IAM user reaches only the tokens belonging to that user. Coverage of the whole account comes from attaching it to a member account in AWS Organizations, where it takes the form of a service control policy (SCP).